Finding one gap between a creator's own values and those of the audience or market, and rehearsing one trade-off where pressing harder on one dimension of value costs another, are the tasks that close an exercise in Claude Academy's AI Fluency for Creative Work course. They come after rating three real pieces on the Creative Value Lens dimensions (Expression, Connection, Distinctiveness), in the exercise called "Your Work Through the Lens."